Turning async tools off for a recurring agent, perhaps to avoid the runtime and token costs they can add, requires an explicit value in Claude Managed Agents (beta). A `null` will not clear the setting and earns a 400 error instead. The session now running keeps what it copied at startup, and the next scheduled run picks up the change. The field on the scheduled deployment is `async_tools`, and `{"type": "enabled"}` switches the tools back on. The Python SDK call looks like this:

```python
client.beta.deployments.update(
    deployment.id,
    async_tools={"type": "disabled"},
)
```